**Diagnosing a 400 error on a model that accepts prefills**

A 400 error can still come back from a Claude 4.5 or earlier model when a Messages API request ends with developer-written `assistant` text, known as a prefill. Read the error's `message` first, because it says what went wrong. One thing to look for is trailing whitespace at the end of the prefilled text. Another is the use of structured outputs in the same call: a prefill can't be combined with `output_config.format`. Either condition alone is enough to get the request rejected.